**`EntityProfile` and `TimeRange` in the Claude Cookbook knowledge graph guide**

`EntityProfile` is the Pydantic model that defines a node profile in the Claude Cookbook guide "Knowledge graph construction with Claude", published March 23, 2026. This Python class has three fields: a prose `summary`, a list of strings called `key_facts`, and a nested `time_range`. The nested model, `TimeRange`, holds two strings. Its `start` is a year (YYYY), a year and month (YYYY-MM), or "unknown". Its `end` takes the same two date formats or "ongoing".

```python
from pydantic import BaseModel

class TimeRange(BaseModel):
    start: str  # YYYY or YYYY-MM, or "unknown"
    end: str  # YYYY or YYYY-MM, or "ongoing"

class EntityProfile(BaseModel):
    summary: str
    key_facts: list[str]
    time_range: TimeRange
```